A Markdown runbook step can carry a Claude Code deep link, a `claude-cli://` URL that opens a terminal session with a prompt pre-filled. The pattern looks like this:

```markdown
[Open Claude Code in the gateway repo](claude-cli://open?repo=acme/web-gateway&q=<URL-encoded prompt>)
```

Replace `acme/web-gateway` with the repository slug of your own service. Two prerequisites apply to each engineer before clicking: the `claude-cli://` handler must be registered on their machine, and they must have run `claude` in their local clone or worktree.